The `/ai-inventory` skill in the ai-governance-legal plugin tells Claude what to do when an AI system matches one of the practices prohibited by Article 5 of the EU AI Act. Claude is to record the system's tier as `prohibited`, flag the use case as stop, and route it to the governance team's prohibited-practice workflow. The Article 5 check is the first one in the tier step of the skill's classification walk-through.